The tool call cut off by the 1-hour sandbox limit has one of two outcomes in self-hosted Claude Managed Agents on Kubernetes and Docker Compose. It runs again from the start in the new sandbox, unless your client approved it, in which case it returns an error. For long turns, have the agent upload or push its work along the way, and steer clear of commands that do harm when executed twice.